Lena wrote a small script that checks Git commands when Claude Code runs them. It was launched for every shell command, including `ls` and `npm test`, and its first lines did nothing but inspect the command and exit when it wasn't Git. Most launches were wasted processes.

The conditional `if` field for hooks moves that check out of her script. A hook is an action that Claude Code runs when a given event occurs. Claude Code 2.1.85 (March 26, 2026) added the `if` field to filter when a hook runs, reducing process spawning overhead. The field uses permission rule syntax, so Lena adds this to her hook:

```json
"if": "Bash(git *)"
```

The rule matches Bash tool commands that start with `git`. Her hook now runs for those commands only, and she can delete the early-exit code.